**When a subscriber loses access mid-subscription**

A user who is removed from a Slack channel should stop receiving that channel's events, even though the subscription was valid when it was created. An MCP server handles this by rechecking permissions from time to time, which is a SHOULD-level recommendation. Once access is found to be gone, the subscription ends, and the server signals the termination in the way defined for the delivery mode in use. This behavior is the delivery-time authorization rule of SEP-3415, the Model Context Protocol Events extension proposal created 2026-10-05.